An administrator of a Claude Enterprise organization who wants to know which people drive the most Claude spending needs a per-user breakdown in USD, sorted by spend, for a span of dates. That ranking comes from the Get Per-User Cost endpoint, `GET /v1/organizations/analytics/user_cost_report`. Two conditions apply: the organization must be on the Claude Enterprise plan, and the API key must have the `read:analytics` scope. Because the endpoint is legacy, an integration built today should prefer `GET /v1/organizations/analytics/cost`.